**Exercise with solution: an agent that inspects files and changes nothing**

**Problem.** Configure the built-in toolset of Claude Managed Agents (beta) for an agent that answers questions about a codebase in its sandbox. It should have no shell, no file-changing tools and no web tools. Give the answer in JSON and for the Terraform provider.

**Sorting the tools.** The toolset `agent_toolset_20260401` holds eight. Three fit the job: `read` opens a file on the sandbox filesystem, `glob` finds files by glob pattern, and `grep` runs regex searches over text. Five do not: `bash` runs shell commands, `write` writes files, `edit` does string replacement inside a file, `web_fetch` retrieves a URL's content, and `web_search` looks up information on the web.

**Choosing the approach.** Disabling five tools one by one works, but starting from nothing is shorter. The `default_config` object applies to every tool in the set, and an entry in `configs` overrides it for one tool.

**JSON solution.**

```json
{
  "type": "agent_toolset_20260401",
  "default_config": { "enabled": false },
  "configs": [
    { "name": "read", "enabled": true },
    { "name": "glob", "enabled": true },
    { "name": "grep", "enabled": true }
  ]
}
```

**Terraform solution.** This value is the `tools` argument of an `anthropic_beta_agent` resource. The names that JSON carries in `type` and `name` turn into keys.

```hcl
tools = [
  {
    agent_toolset_20260401 = {
      default_config = { enabled = false }
      configs = [
        { read = { enabled = true } },
        { glob = { enabled = true } },
        { grep = { enabled = true } },
      ]
    }
  },
]
```